Priya built a help assistant for a museum's volunteer handbook. Her script splits the handbook and converts every piece into numbers each time a volunteer asks Claude something, repeating identical work on an unchanged document.

A retrieval-augmented generation (RAG) pipeline, which retrieves relevant text for Claude's prompt, separates this work into two phases. The first phase is preprocessing, done ahead of time before any user submits a query. It covers chunking the handbook, generating an embedding (a numerical representation) for each chunk, and storing those embeddings in a vector database. The system then waits.

The second phase begins when a volunteer asks a question. It embeds the query, searches the vector database for the closest stored embedding, and builds the prompt for Claude. Priya should move the first three steps out of her request handler and keep only the last three there.